**Limiting the rollout to the sales team**

Noor handles IT for a software reseller where employees may approve apps for themselves. She wants only the twelve salespeople linking their work accounts to Claude for now, and she has been relying on everyone else not noticing the option.

Claude's Microsoft 365 connector supports group-based access. In Microsoft Entra, Noor can set Assignment required on both Claude applications and assign the sales team. Because her tenant allows user consent, this matters twice: requiring assignment means only an administrator can approve the applications' permissions, and only the people she assigns can use the connector. The setting belongs on both applications. The other supported route to group-based access is scoping a Microsoft Conditional Access policy to specific security groups.